Lena, a reliability engineer, has a C# status board that shows when Anthropic last delivered telemetry to her company's monitoring system and what the latest failure was. She built it on the beta, and after a package update the fields that it read are gone.

The board uses telemetry destinations. Anthropic C# SDK 13.22.0 (2026-12-16) added support for them outside beta and removed the deprecated fields from the beta resource. That resource stopped sending a beta value by default and took the same fields as the generally available API.

Two edits repair her code. She reads `last_error`, `last_error_at` and `last_success_at` under `delivery_health.traces` instead of directly under `delivery_health`. Where the board removes a destination, she reads `telemetry_destination_id` from the delete response, which has that field instead of `id`.